An organization's approval rules still govern card requests and limit changes when they are made from Claude through the Pliant connector, according to its marketplace listing. Requesting a card, changing a limit, locking or unlocking a card and approving requests make up the Cards feature of that connector, which works with Pliant, a corporate card and spend management platform.